Five seconds of sleep after any refusal: that is the rule a farming cooperative's developer hard-coded into the script that adds Claude to the Slack channels of its member farms. Some requests still come back `429` after the pause.

The script calls the Claude Tag API, a beta available to Claude Enterprise organizations only. A `429` from it has two possible causes. The organization is over one of the Claude Tag API rate limits, or Slack limited the channel lookup that a setup request performs.

The response says how long to wait. The script should read the `retry-after` header, wait that number of seconds, and then resend the request. Replacing the fixed five-second sleep with the header's value handles both causes, since the same instruction applies to each.